Suppose a seating-chart assistant for wedding planners keeps being refused Claude API access, and its developer wants to compare the token's contents with the configuration. The token looks like an unreadable string.

In Workload Identity Federation (WIF), that string is the assertion, a JWT from the identity provider. The authentication history in the Claude Console is the first stop. When debugging must continue from the JWT itself, this shell command decodes its payload:

```bash
jq -rR 'split(".")[1] | gsub("-";"+") | gsub("_";"/") | @base64d | fromjson' <<< "$JWT"
```

The checks then run in this order:

1. `iss` against the registered `issuer_url`.
2. `aud` against the federation rule's `audience`.
3. `sub` against `subject_prefix`, and each entry of the rule's `claims` map.
4. `exp`, `nbf` and `iat` against the current time.
5. Reachability of the JWKS, the issuer's set of public signing keys.